# Meeting notes: "AWS" means two different things for our compacting coding agent

**Topic.** The coding agent runs long sessions, so it relies on compaction (the API summarizes older messages) and sends thinking blocks back to a model with preserved thinking. The roadmap ticket said only "ship on AWS". The feature is in beta on the Messages API on two AWS routes, with different models.

**What we established**

- Amazon Bedrock lists four models: Claude Fable 5.1, Claude Opus 5.5, Claude Sonnet 5.5 and Claude Haiku 5.5. Absent from it are Claude Fable 5.2, Claude Opus 5.6, Claude Sonnet 5.6, Claude Mythos 5.2 and Claude Mythos 5.1.
- Claude Platform on AWS lists seven: a pair of Fable versions (5.2 and 5.1), a pair of Opus versions (5.6 and 5.5), a pair of Sonnet versions (5.6 and 5.5), and Claude Haiku 5.5.
- The difference between the routes is exactly three models: Claude Fable 5.2, Claude Opus 5.6 and Claude Sonnet 5.6. Within AWS, anyone who wants one of them for this feature needs Claude Platform on AWS.

**Discussion.** Oren wants the agent on Claude Fable 5.2. Lin had drafted the Bedrock integration and asked whether it could be kept. It could be kept with Claude Fable 5.1, which appears on every platform's list except Microsoft Foundry (hosted on Azure). Claude Fable 5.2 is missing from Azure-hosted Foundry too, and from Amazon Bedrock as well.

**Decisions**

1. The Claude Fable 5.2 build targets Claude Platform on AWS.
2. Lin's Bedrock work continues as a Claude Fable 5.1 build.
3. Tickets name the AWS route from now on.